A product manager at a small software company has to tell her team whether changing the model behind their assistant could make it faster, and she wants a reported result from a company that has done it.

The Cove customer case study published on claude.com offers one. Cove, a visual workspace for collaborating with AI, reported three outcomes from integrating Claude. Response times were 30% faster compared to its previous solutions. Response accuracy and context understanding improved. Cove also achieved what the case study calls optimal performance by pairing best-fit Claude models to different use cases: Claude 3.5 Sonnet for much of the core reasoning and Claude 3 Haiku for real-time interactions. The 30% figure describes Cove's own product measured against what Cove used before, so the manager should present it to her team with that comparison attached.